**MCP toolset policy and tools a gateway adds later**

An MCP toolset's permission policy in Claude Managed Agents on Amazon Bedrock (beta) is not limited to the tools that existed when you set it. MCP servers on this platform are AgentCore Gateways, and the policy also covers tools that the gateway adds later. If the policy is `auto`, the default where available, those added tools can run without your approval.